**What is Carbon Arc in the Claude marketplace supposed to do?**

The Carbon Arc MCP Server appears in the Claude marketplace with the tagline "Data infrastructure for the AI economy." Carbon Arc describes the server as a data infrastructure layer that converts natural language questions into real-world signals for decision-making. According to that description, it does so by providing access to proprietary data. A person asks a question in ordinary language, and the server connects that question to the proprietary data it offers. The marketplace listing includes an "Add to Claude" link for the server.